The bottleneck map is an exercise in the Scale-stage chapter of Anthropic's Founder's Playbook for building an AI-native startup. The founder asks Claude to list every workflow, decision and approval in the operational layer that is currently routed through the founder. Next, the founder asks Claude to extrapolate what happens to each item if the founder is unavailable for a week. According to the playbook, the workflows that stall are the ones where the founder is still hands-on enough to derail progress.